An organization that turns on the Compliance API on Claude Platform and then queries earlier dates in the Activity Feed will not find its ordinary activity there, because recording begins at first enablement with no backfill. Entries older than that moment can still show up in one case. They are Access Transparency events, which get recorded with the Compliance API switched off, provided the organization is enrolled in Access Transparency.